**Can a burst of newly created agents get locked out of an MCP server, and for how long?**

It can happen, and it lasts until the next minute. With workload authorization grants (beta, by request, in Claude Managed Agents), a grant is the short-lived JWT that Anthropic signs and exchanges for an access token. Anthropic limits how many grants it signs for your organization each minute. Past that limit, calls that need a new token fail until the next minute begins.

New agents are exposed to this because each agent gets its own access token for each `wag` credential, requested the first time a call needs it. The limit is counted for the organization as a whole. Sessions of one agent share that agent's token for a credential, so they don't each need a new one.